Needing Claude Opus 5.6, a Claude Fable model or a Claude Mythos model for the computer use tool settles which Microsoft Foundry hosting option to pick. Those models are listed for desktop control on Microsoft Foundry (hosted on Anthropic) and are absent from the Azure-hosted option. What the Azure-hosted option does make available outside beta is Claude Haiku 5.5, Claude Sonnet 5, 5.5 and 5.6, and Claude Opus 4.8, 5 and 5.5. No other platform lists fewer computer use models than Microsoft Foundry (hosted on Azure).